`check-design-rights` is one of the skills in the Print on Demand Listings for Etsy plugin for Claude. It examines a print on demand design or quote before the item is listed on Etsy, looking for brands, characters, song lyrics, teams and famous people. The skill is intended for the moment when a seller asks whether they can sell a design, a quote or fan art.